**How to fetch a transaction the way `tres-tx-story` does**

The `tres-tx-story` skill in the TRES Finance plugin for Claude Code explains blockchain transactions by hash. These steps cover its data retrieval.

1. Connect to the `TRES Finance MCP` server (`https://ai.tres.finance/mcp`), which handles all of the skill's calls.
2. Call `get_viewer` without arguments to confirm that the session is valid.
3. Run the GraphQL query `GetTransactionByHash`, passing the user's hash as `identifier`. This shortened form omits some of the fields that the full query requests:

```graphql
query GetTransactionByHash($hash: String!, $currency: String) {
  transaction(identifier: $hash, currency: $currency, limit: 1) {
    results {
      identifier
      platform
      timestamp
      success
      decodedFunctionName
      fromAddress { identifier displayName isInternal customAccountName }
      toAddress   { identifier displayName isInternal customAccountName }
      contract    { identifier contractName protocols applications }
      classification { activity action functionName }
      children { id amount balanceFactor type fiatValue }
    }
  }
}
```

4. Supply the variables `{ "hash": "<user_provided_hash>", "currency": "usd" }`.
5. If 0 results come back, query again with `identifier_Contains` and the hash's last 20 characters. Should that also be empty, strip the `0x` prefix and retry, since some chains may have their hashes stored without it.
6. Read the result. The hash is in `identifier`, the blockchain (ETHEREUM, SOLANA and so on) is in `platform`, the date and time are in `timestamp`, and the outcome is in `success`. The smart-contract function called appears in `decodedFunctionName`, and the top-level sender and receiver appear in `fromAddress` and `toAddress`. Take the contract, if there is one, from `contract.contractName`, and build the TRES classification label from `classification.activity` plus `.action`. The sub-transactions are in `children[]`.